**Move to project** brings a chat or cloud session's work into a Claude Code project (public beta on Pro, Max, Ultra, Team, and Enterprise plans). Where a session's menu shows **Continue in project** instead, choose that. These options don't extend to threads, the sessions Claude starts in a project: a thread belongs to one project, and you can't move or copy it to another project or move it out to stand alone.